**Questions and Answers on the WisdomAI Plugin for Claude**

*What does someone type to use WisdomAI?*
The plugin's Claude marketplace listing offers sample prompts. "How did Q3 net revenue track against plan in EMEA?" queries governed data. "Which definition of net revenue was used, and what data did it come from?" traces an answer. "What data do I have access to, and which metrics are defined for finance?" shows what is available.

*Which listed tools are named for chats?*
There are three: `new_chat`, `get_chat_result` and `cancel_chat`.

*Which domain objects have list, get and delete tools?*
Metrics have `list_domain_metrics`, `get_domain_metric` and `delete_domain_metric`. Knowledge has `list_domain_knowledge`, `get_domain_knowledge` and `delete_domain_knowledge`. Synonym sets have `list_domain_synonym_sets`, `get_domain_synonym_set` and `delete_domain_synonym_set`.

*What about the other domain objects?*
Entities have `list_domain_entities` and `get_domain_entity`. Tables have `list_domain_tables` and `get_domain_table_descriptions`. Relationships have `list_domain_relationships` and `delete_domain_relationship`. For domains themselves the listing shows `list_domains_v2`.

*Are there tools for drafts and reviewed queries?*
Yes. The draft tools are `create_domain_draft` and `get_domain_draft`. The reviewed-query tools are `list_reviewed_queries`, `get_reviewed_query` and `delete_reviewed_query`.

*What happens to a correction?*
According to the listing, WisdomAI proactively spots where its context fell short and sends proposed changes through expert review and versioning. A correction then becomes governed organizational knowledge instead of a one-time fix buried in an individual conversation.